**Finding the heaviest committers**

An engineering manager, Declan, is recruiting mentors and wants the developers who commit the most code with Claude Code. His report lists people alphabetically by email.

That ordering is the default of the Claude API's List User Activity endpoint (Claude Enterprise plan, `read:analytics` scope), where `order_by` sets the sort field and defaults to `email_address`. Declan can name a metric instead:

```
GET /v1/organizations/analytics/users?order_by=claude_code_metrics.core_metrics.commit_count
```

Other accepted values include `web_search_count`, `last_activity_date` (only with `starting_date`) and selected metrics under `chat_metrics`, `chat_cowork_unified_metrics` (only where Chat and Cowork unified is available), `claude_code_metrics.core_metrics`, `cowork_metrics`, `design_metrics` and `office_metrics` for excel, outlook, powerpoint and word. Examples are `chat_metrics.message_count` and `office_metrics.word.message_count`. An unsupported value returns 400, as does sending `order_by` together with `group_by[]`.